A team that wants Claude to determine its own amount of reasoning, but runs Claude 4.5 or an earlier model, has to change models first. Adaptive thinking (`thinking: {type: "adaptive"}`) comes only with a migration to a more recent model. Until that migration happens, leave the manual `budget_tokens` setting in the Claude API request, since extended thinking is the only type those older models support.